Before touching any code in a move from `claude-opus-5-5` to `claude-fable-5-2`, find out how the organization's data retention is set up. Claude Fable 5.2 needs 30-day retention, and on the Claude API a workspace that lacks it without Anthropic's express authorization sees every Claude Fable 5.2 request fail with a 400 `invalid_request_error`. There are two ways forward: turn on 30-day retention for that workspace, or have the Anthropic account team confirm eligibility. This first step applies to organizations on a legacy zero data retention arrangement, known as Legacy ZDR.